**Q: Rival brands in Claude support chat replies. How to keep them out?**

Implement a competitor mention filter. It is one of the guardrails that Anthropic recommends for a Claude customer support chatbot, and its purpose is brand focus: the chatbot should not mention any competitor's products or services.

The scope covers services as well as products. For a car insurance bot, another insurer's coverage plans would fall under the filter. It is a step that you add to the chatbot yourself, next to other input and output guardrails such as cross-checking responses against company policies and avoiding unauthorized promises or agreements.